**I've reviewed plenty of earnings notes built on the wrong quarter. What slips does Anthropic's earnings-analysis skill warn Claude about?**

Five common mistakes are listed in the workflow of the earnings-analysis skill, part of the earnings-reviewer plugin in anthropics/financial-services:

- Using earnings data from training without searching.
- Assuming that a quarter such as "Q3 2024" is the latest based on expectations.
- Grabbing the first earnings release found without checking its date.
- Not comparing the release date to today's date.
- Proceeding when the release is 4+ months old.

The approach that the workflow calls correct is to check today's date first, search explicitly for "latest" or "most recent," read the actual release date on the materials, and confirm that it is within 3 months of today.